# Team memo: giving Claude enough information to use our tools

**To:** the agent team
**About:** invalid calls to client tools on the Claude API (`claude-opus-5-6`)

During testing we have logged calls that arrive without required parameters. Such calls usually indicate that Claude lacked the information it needed to use the tool correctly, so this memo lists three places where we can supply more.

**1. Tool descriptions.** While a tool is in development, the best response to an invalid call is to write more-detailed `description` values in the tool definitions and send the request again. Start here, because it addresses the usual cause.

**2. Error results.** The other response is to continue the conversation. We answer the call with a `tool_result` block that has `"is_error": true`, and the model may then call the tool again. Our loop must cap those retries.

The text of any error result is information too. A lone `"failed"` forces a guess, while a message that states the problem and the next step gives Claude context to recover or adapt. Use this JSON block as the pattern:

```json
{
  "type": "tool_result",
  "tool_use_id": "toolu_01A09q90qw90lq917835lq9",
  "content": "Rate limit exceeded. Retry after 60 seconds.",
  "is_error": true
}
```

**3. Strict tool use.** Where inputs have to follow a tool's schema, the Claude API feature for the job is strict tool use. It is switched on in the tool definitions with `strict: true`.

**Actions.** Tool owners should review their `description` values, replace generic error strings, and list the tools that need `strict: true`.